How much of an add-on's retirement can run unattended? A developer at a dental supply distributor has to estimate this before promising a hands-free cleanup of Claude's old ordering helper in Slack.

Most of it can be scripted with the Claude Tag API, a beta for Claude Enterprise organizations. The script lists the Claude Tag Bundles, which give Claude tools in Slack, reads their plugins and removes the one being retired. Two cases can still need a person in claude.ai.

First, the API can't change some Bundles, and when it refuses one, the plugin is removed from that Bundle in claude.ai. Second, listing and reading Bundles can miss other attachments. These include all of Slack, a Slack workspace, and a Slack channel where an admin or a member added the plugin. His estimate should include that manual pass, and a running session might still keep the plugin.